**Combining conditions in an artifact activity query**

To see only shared artifacts that are either Markdown or SVG, a caller of the Claude API's Get Artifact Activity endpoint (`/v1/organizations/analytics/artifacts`) sends three conditions:

```
filter[]=artifact_type:text/markdown
filter[]=artifact_type:image/svg+xml
filter[]=is_shared:true
```

The two `artifact_type` conditions are alternatives because they name the same dimension (OR), while `is_shared` is a different dimension and must hold as well (AND). Every condition is a `dimension:value` string passed through the repeatable `filter[]` parameter, which accepts up to 100 of them.